Working from a shell script, the maintainer of a birdwatching app has to send Claude a folder, `field_guide/`, containing instructions and two species lists. It is unclear whether the folder has to be archived first or whether loose files are fine.

Claude Platform accepts a custom Agent Skill (a folder with a `SKILL.md` file plus supporting material) in either form: a zip archive or individual file objects. To make the archive, zip the folder recursively:

```bash
zip -r field_guide.zip field_guide/
```

Whichever form is chosen, each uploaded file is identified by the file name attached to it. In cURL that name comes from the `;filename=` suffix, and in the SDKs it comes from the file name arguments. When sending loose files, set those names deliberately, because `SKILL.md` must land at the upload root or at the top of one enclosing folder.